A backend developer at a sports-statistics site is writing the internal wiki entry on how the team names the Claude model in its requests. He has heard colleagues say "alias" and "snapshot" in meetings, each seeming to mean something slightly different, and he doesn't want to write down a guess.

Claude's naming has three concepts: model IDs, aliases and pinned snapshots. The page titled "Model IDs and versioning" explains how each works, at https://platform.claude.com/docs/en/about-claude/models/model-ids-and-versions, and his wiki entry can link to it for the definitions.

He can also record the concrete IDs his team uses, since they depend on the platform. Claude Opus 5 is `claude-opus-5` on the Claude API, `anthropic.claude-opus-5` on Amazon Bedrock, and `global.anthropic.claude-opus-5` on Amazon Bedrock (bedrock-runtime).